One of the agents in a product owner's system runs on instructions written by a partner company, and he asks whether simplifying everything means absorbing it too. The support-desk example in anthropics/single-agent-loop-kit shows a case where the answer was no. Its audit of 2026-10-08 gave the claims subagent the verdict "keep", with high confidence.

In the example, Harbor Mutual, an outside insurer, owns the claims prompt and requires the claim record to be the customer's own conversation with its agent. The claims agent is also multi-turn with the user. The plan therefore leaves its prompt untouched, and `handoff_to_claims` and `ClaimsSession` stay while other subagents fold into the main loop. The evidence cited is `subagents.py:62-65` and `claims.md:1-3`.